A legal operations manager at a software company has been asked to document what happens, and in what order, when the team's lawyers start a new internal inquiry with Claude. He wants to know which files get read before any work begins.

The `investigation-open` skill, part of the `employment-legal` plugin in Anthropic's claude-for-legal repository, sets a fixed order. It tells Claude first to load the plugin configuration:

```
~/.claude/plugins/config/claude-for-legal/employment-legal/CLAUDE.md
```

That path is where the plugin stores the user's configuration, which survives plugin updates. Next, Claude is told to load the `internal-investigation` reference skill and run its Mode 1, labeled Open. The reference skill is the one that holds the detailed intake, privilege-formation requirements, sources checklist and log templates. His document therefore lists the configuration first and Mode 1 (Open) second.